**Who approves a file upload change to the MCP specification**

Wider review is reserved for breaking or fundamental changes to the Model Context Protocol (MCP) spec, on top of group consensus and Core Maintainer sign-off. An additive change skips the wider review but still goes from consensus to the Core Maintainers. In-scope technical design needs consensus alone, while a request to widen the scope must be approved by Core Maintainers. These tiers govern the MCP File Uploads Working Group.